# Worked Example: Building an employment-legal Profile from Thin Records

Suppose a company runs the cold-start-interview skill from the employment-legal plugin in Anthropic's claude-for-legal repository. Most of its staff work in California, one employee is in Montana, and its files sit in scattered folders with no system. The user can find only six recent employment documents.

**Document count.** The skill looks for a mix of termination memos, offer letters, severance agreements, PIPs and accommodation requests. Ten is its floor and twenty gives a much clearer picture, with 10-20 as the aim for users who have an HRIS (an HR system) or good visibility into their documents. This company has poor visibility, so the six are accepted. Each profile section built from fewer than 10 documents carries the flag `[LIMITED DATA — N documents reviewed]`, with N being 6 here.

**California row.** The skill's jurisdiction table lists these special rules for California: no non-competes, final pay due on the last day (or within 72 hours if the employee quits without notice), meal/rest break penalties and PAGA exposure. Any termination and any restrictive covenant auto-escalate. The user is later told that this is the row to double-check.

**Montana.** No memo ever mentioned the state. The skill instructs Claude not to invent rules for jurisdictions the user didn't name, and it uses Montana as its own illustration of the note to write instead:

```
[Montana: 1 employee, no history — research on first issue]
```

**Writing the profile.** The result goes to the plugin config, structured by the template at `${CLAUDE_PLUGIN_ROOT}/CLAUDE.md`. Its key sections cover the jurisdictional footprint, review triggers for hiring and termination, high-risk flags, and the escalation table specific to each jurisdiction.